Non-technical employees at Jamf can build interactive, reusable tools without involving engineers. Anthropic's customer story on the Apple device management and security company describes how this became possible for every holder of a Claude Enterprise license there. Since early 2026, Jamf has had the capability turned on across all of those licenses through Claude Cowork.